**Whose price applies to a consultation?**

*Quick one. Claude Managed Agents (beta). The agent asks its advisor for guidance. Agent's rates or advisor's, and where do the tokens show?*

The advisor's. When the primary thread consults its advisor mid-turn, the consultation is billed at the advisor model's rates. For an agent on `claude-sonnet-5-6` configured with `"advisor": {"type": "enabled", "model": "claude-opus-5-6"}`, consultation tokens are charged at Claude Opus 5.6 rates.

Those tokens appear in two places: the usage of the advisor thread, and the session's totals. Use the thread's usage to isolate what a consultation consumed, and remember that the session figure already includes it. Advisor threads are the entries in the session's thread list whose `agent` is `{"type": "advisor", "model": ...}`.